To authenticate a Claude Message Batch creation call on Google Cloud (Anthropic managed), the curl example sends a Google access token as the bearer value, next to `anthropic-version: 2026-10-21`:

```bash
curl https://claude.googleapis.com/v1/projects/$ANTHROPIC_GOOGLE_CLOUD_PROJECT/locations/global/workspaces/$ANTHROPIC_GOOGLE_CLOUD_WORKSPACE_ID/invoke/v1/messages/batches \
    -H 'Content-Type: application/json' \
    -H 'anthropic-version: 2026-10-21' \
    -H "Authorization: Bearer $(gcloud auth application-default print-access-token)" \
    -d '{"requests": [{"custom_id": "my-custom-id-1", "params": {"max_tokens": 1024, "messages": [{"content": "Hello, world", "role": "user"}], "model": "claude-opus-5-5"}}]}'
```

The shell substitutes the token into the header when the command runs. It is the application-default access token printed by `gcloud auth application-default print-access-token`.